An organization may want its IT or security team to decide, from one place, who can reach which Model Context Protocol (MCP) servers, rather than leaving every employee to authorize every server one by one. MCP handles this by routing access control through the organization's existing identity provider (IdP). The feature that does so is the Enterprise-Managed Authorization extension, and its identifier is `io.modelcontextprotocol/enterprise-managed-authorization`.